**Q: A second team just registered their own Okta service app and asked me to loosen my existing Claude federation rule so it covers them too. Should I?**

A: Give them a rule of their own. With Okta Workload Identity Federation, create a separate Anthropic federation rule for each service app instead of sharing one across apps, and lock each rule's `match` block to the narrowest scope that fits its use case.

For the new rule, set `subject_prefix` to their app's full Client ID with no trailing `*`, and pin `audience` to `https://api.anthropic.com`. Leave your own rule pinned to your Client ID. Removing `subject_prefix` to let them in would make the rule match every service app on that Okta authorization server, because those apps all share one issuer.